Keeping the caption panel scrolled to the bottom takes one small effect in the Zoom plugin's React `LiveTranscription` sample, built on the Zoom Video SDK for Web. Whenever the `transcriptions` state changes, a `useEffect` with the dependency array `[transcriptions]` sets the scroll position of the caption container to its full scroll height. The effect reaches that `<div>` through a ref created by `useRef<HTMLDivElement>(null)` and named `containerRef`.

```typescript
containerRef.current.scrollTop = containerRef.current.scrollHeight;
```